**Q: Only the account owner can use the skill that invites teammates to the Amazon Selling Partner plugin, correct?**

No, three roles are named. The `invite-secondary-users` skill helps the account owner, an administrator or a permissions manager of a Seller Central account invite their secondary users to use the Selling Partner plugin, according to the plugin's Claude marketplace listing. An administrator or a permissions manager can therefore handle the invitations as well as the owner. The plugin itself, currently in beta, connects an Amazon Seller Central account to Claude so that sellers can ask about sales, inventory and listing performance.